**Q: A colleague told me Caylent uses its Accelerate system during sales, before the customer has even signed anything. Is that true?**

Your colleague is right. Caylent, an AWS consultancy, also runs Accelerate, its Claude-based agentic delivery system, before a contract is signed. That run produces three things: a complexity breakdown, a time estimate and projected savings.

According to Anthropic's case study on Caylent, this pre-sales environment analysis takes hours rather than weeks. The stated effect is that the first sales conversation starts from evidence.